An antiques auction site uploads each sale's catalog PDF to Claude from a C# service. While drafting the team wiki, the developer types: "Catalogs are erased automatically a week after upload, so no housekeeping is needed."

That sentence claims more than the Claude Files API promises. Setting `ExpiresInSeconds` on `FileUploadParams` decides when a file expires, and a message that references an expired file fails. It is not a guaranteed-deletion control. Anyone planning to rely on expiry for data handling should first read the File expiration section at `https://platform.claude.com/docs/en/build-with-claude/files.md`.

An accurate wiki entry would say that catalogs are uploaded with `ExpiresInSeconds = 604800`, that the seven days run from the upload and can't be changed, and that messages pointing at a catalog fail after that time. The upload goes through `client.Files`, with no beta header, on Anthropic C# SDK 12.41.0 or later.